**Where is the menu to activate the Claude add-in on a Mac?**

*I use Home, Add-ins on my Windows PC to start Claude in PowerPoint. Do I follow the same path on my MacBook?*

The path differs by platform. On Mac, you activate a Claude for M365 add-in inside the Microsoft 365 app through Tools, Add-ins. On Windows, the route is the one you already know: Home, Add-ins. Activation matters if you want Claude to work across apps, meaning it reads from one app and edits in another, because each add-in has to be activated at least once before cross-app features can be used. The "Let Claude work across files" toggle in Settings is per-device, so check it on the MacBook too.